What the team still doesn't know, how the study was run and which limitations or biases apply are recorded at the very end of the report, under Questions for Further Research and Methodology Notes. Just before them, recommendations are ordered as high, medium and lower priority. Each one gives a reason, and the high-priority one also states which findings it rests on. The `/research-synthesis` skill in Anthropic's Design plugin ends its output template this way.